**Questions and Answers: Agentic Workflows at FutureHouse**

*Why does FutureHouse use agents instead of a fixed sequence of steps?*
Skarlinski of FutureHouse argued that many problems in science, especially those involving literature or many data sources, are nonlinear. Answering a question means thinking of a subhypothesis, looking at the quality of the information, evaluating it, and perhaps running a different search afterward. "This process is fundamentally agentic. You can't do it with a linear workflow," Skarlinski said.

*Has FutureHouse tested that claim?*
It ran controlled studies, which found that removing the agentic step "statistically significantly decreases the output accuracy of questions" compared to its full agent system.

*What coordinates the agents' work?*
They operate within Aviary, FutureHouse's open-source framework and environment for AI agents. Aviary coordinates how the agents interact with scientific tools and manages complex research workflows. The name follows the nonprofit's bird-themed convention, which was inspired by birds' natural intelligence and its amplification through tool use.

*Can a scientist check how an answer was reached?*
Yes. On the Claude-powered platform, researchers can see the reasoning behind conclusions and why specific citations were selected, which gives the provenance that scientific work demands. Skarlinski likened the agents to next-generation search tools that process vast amounts of data and also explain their reasoning.

*What practical gains were reported?*
According to Anthropic's FutureHouse case study, literature reviews were finished in days instead of months, and drug discovery teams were more efficient at identifying promising candidates.